Clues from a crossword generator keep ignoring the weekly theme. The puzzle text passes through several helper functions before it reaches Claude, and nobody on the team knows what the final prompt looks like.

The Anthropic Python SDK can write out what it sends. Set its logging level in the shell before starting the generator:

```bash
export ANTHROPIC_LOG=debug
```

At `debug`, the SDK logs request bodies, and the prompt is part of the request body. The team can read the log and check whether the theme made it into the message. The other level, `info`, would not help here, because it logs only a line for each request.

Debug output needs careful handling. Along with prompts, it can contain credentials, so the team should keep these logs private and not paste them into a public bug report.